A 409 Conflict from the Claude API gets another automatic try from the Anthropic PHP SDK, as do 408 Request Timeout, 429 Too Many Requests, any 5xx server error, a timeout and a connection error. A response can overrule this status-based decision, however. If a 503 response says not to retry, the SDK does not repeat it, and if a response with some other status asks for a retry, the SDK honors that too. The response header that carries this instruction is `x-should-retry`, set to `true` or `false`.